Two people at a language school work on the same Zoom chat bot. The webmaster only wants it on the enrolment page, with control over its campaign. The mobile developer wants that same web chat wrapped inside the school's phone app. They wonder whether Claude is pointed to the same guidance for both.

It is not. In the partner-built Zoom plugin in `anthropics/knowledge-work-plugins`, the Zoom Virtual Agent skill `build-zoom-virtual-agent` has three platform sub-skills: `web/SKILL.md`, `android/SKILL.md` and `ios/SKILL.md`.

The skill tells Claude to stay on the web skill when the user asks only for a website bot embed and campaign controls, which describes the webmaster's request. When the user asks for mobile native wrappers around web chat, it tells Claude to route to the Android or iOS skill. The mobile developer's request goes to whichever of those matches the app's platform.